Claude Cowork is one of the Anthropic products that Thomson Reuters CTO Joel Hron uses in his own work, according to Anthropic's July 8, 2026 article about the company. Hron turns to it to take on the perspective of a CFO or a strategy officer and to pressure-test ideas from that vantage point. The same article notes that product, operations and business teams across Thomson Reuters use Claude Cowork for process automation and light prototyping.